The **Connect** button is the inline sign-in prompt that Claude shows in a conversation when a lazy-authentication connector, one that defers OAuth until a protected tool is called, refuses that call properly. Its absence is a useful diagnostic. If users get "please sign in" text in the chat in its place, the MCP server is sending the wrong response: a `200` tool error where a transport-level `401` belongs. One case shows no prompt by design: when the user's organization has Enterprise Managed Auth configured for the connector, the `401` triggers a silent token exchange instead.